A meeting-notes product keeps a long chat with Claude and occasionally makes a side call to condense it. The side call uses its own short instructions and drops the tools. Although the main chat caches well, the side call never gets a cache hit.

That side call is a fork: a separate Claude API request spun off from a parent conversation, as happens with summarization, compaction and sub-agents. Prompt caching matches the exact prefix and is scoped to a model, so a fork that rebuilds `system`, `tools` or `model` with any difference misses the parent's cache entirely.

The fork should copy all three verbatim from the parent and put its own content at the end:

```json
"messages": [
  ...history,
  {"role": "user", "content": "Summarize the discussion so far."}
]
```

The summarizing instruction moves out of `system` and into that final message, leaving the parent's prefix intact.